Run the calls one at a time, keep the order in which Claude returned them, halt at the first failure, and answer the skipped calls with the exact text that the tool defines. These requirements replace the Claude API's usual freedom to run multiple tool calls concurrently. They apply to a batch action, meaning several member tool calls in a single turn, from the computer use tool or the browser use tool.